After finding sources, a Claude agent commonly does one of two things: compute over the data, or read selected pages in full. Computing calls for `{ "type": "code_execution_20260521", "name": "code_execution" }`, which yields a research agent. Reading full pages calls for `{ "type": "web_fetch_20260209", "name": "web_fetch" }`, which yields the cite-then-fetch pattern. In both Claude API `tools` arrays the finding step is the same entry, the web search tool: `{ "type": "web_search_20260209", "name": "web_search" }`.